**How late is too late to avoid the next Claude charge?**

Renee runs a small bakery and used Claude Pro to rework her menus and supplier emails. Her plan renews on Friday morning, and she has set a phone alarm for late Thursday night so that she gets every last hour before quitting.

That alarm is too late. To avoid being charged for the next billing period, a Claude Pro, Max, or Ultra subscription should be cancelled at least 24 hours before the next billing date. The same guidance applies whether she subscribed on the web, Claude Desktop, Claude for iOS, or Claude for Android. Waiting gains her nothing either, because cancellation only takes effect at the end of the current billing period and the paid plan stays usable until then. Renee can cancel on Monday and still use Claude Pro through the period she already paid for.